To set `CLAUDE_CONFIG_DIR`, `CLAUDE_CODE_TMPDIR`, `TMPDIR`, `TMP`, or `TEMP` for Claude Code, a user should put them in the shell, in user settings, or in managed settings. Since version 2.1.251, a project can't supply them through its own settings file, because these five variables are no longer set by `env` in the project-level `.claude/settings.json`.